Permission errors and invalid requests from the Claude API reach a Swift app in a type that the beta Claude for Foundation Models package keeps non-public, so they cannot be matched by type name. Handle the credential case first, framework-shaped errors (rate limits, timeouts, guardrails, `.contextSizeExceeded`, decoding) second, and everything else last, where `localizedDescription` holds the API's message. Transport errors and remaining `ClaudeError` cases land there too.

```swift
do {
  _ = try await session.respond(to: prompt)
} catch ClaudeError.missingCredential {
  // Credential problem.
} catch let error as LanguageModelError {
  print(error)
} catch {
  print(error.localizedDescription)
}
```